A chain of veterinary clinics keeps a spare laptop running a small timer script whose only job is to start an agent each night to summarize tomorrow's appointments. Whenever the laptop sleeps, the summary is missing.

If the clinics run self-hosted Claude Managed Agents, a scheduled deployment replaces that script. A scheduled deployment runs an agent at set times, and the self-hosted server starts a fresh session for each run. It is meant for work that repeats, a nightly report for example, and for teams that would prefer not to maintain a scheduler themselves.

One condition rules it out. Scheduled deployments are unavailable on a server where the team's own authorization service has replaced the built-in roles. In that setup, the clinics would still need a scheduler such as cron to start each session.